**Q: I run a risk team. Am I right that Anthropic's investment firm guide leaves escalation decisions to humans?**

You are. For risk management, a middle-office seat in Anthropic's guide "The AI investment firm", two things stay with the team: deciding which risks matter and deciding when to escalate. Claude's share of the seat's work is daily commentary, breach notes and scenarios. In practice, the guide's model has Claude writing the note about a breach, while your team judges whether the risk matters and whether it should be escalated. The split comes from the chapter titled "The new operating model".